Estimating a prompt's input tokens ahead of a request works for Google Cloud users regardless of who manages their Claude deployment. The choice between the two offerings changes neither the API involved nor the range of supported models: it is the Messages API, for all models, in both cases. Those offerings, each with token counting support, are Claude Models on Google Cloud (Anthropic managed) and Claude Models on Google Cloud (Google managed).